# Design note: distribution plan for a git-branch mod in Claude Code

**Context.** We have a Claude Code mod, a plugin whose hooks module shows the current git branch above the prompt. It needs Claude Code v2.1.287 or later. Three colleagues want it today, and interest may later spread across the company and beyond it. This note records the route chosen for each stage.

**Stage 1: three colleagues.** We will send them a `.zip` of the plugin's directory; passing along the directory itself works too. For a few people, Claude Code lets a plugin be shared without a marketplace (a listing of plugins that people install from), so we won't set one up yet.

**Stage 2: the whole company.** Mailing archives is meant for a handful of recipients. For an entire organization, an administrator can install the organization's mods through managed settings. This stage therefore depends on an administrator, and we will ask one when demand reaches that level.

**Stage 3: the public.** Two routes make a mod available to anyone:

* List it in a marketplace of our own and make that marketplace's repository public.
* Submit the plugin to Anthropic's directory. The directory takes a mod only from a Verified organization.

**Open question.** We have not confirmed whether our company is a Verified organization. If it is, both public routes are open to us. If it isn't, Anthropic's directory won't accept the mod, and the public marketplace repository becomes the plan for stage 3.